An early stop changes which strict tool calls (calls to tools with `strict: true`) appear in a Claude API response. A strict call that doesn't match its schema at that point is left out, and the calls after it are left out too. When the response is streamed, that call's block can stay open. Run tools only when `stop_reason` is `tool_use`, as in this Python guard, where `run_tools` is your own function:

```python
if response.stop_reason == "tool_use":
    run_tools(response)
```